**Q: `go install` finished without complaint, yet my shell can't find `ant`. Where did the Claude CLI end up?**

It is in `$(go env GOPATH)/bin`, the directory where `go install` places the binary. Your shell finds `ant` only when that directory is on your `PATH`, so add it if it isn't already there:

```bash
export PATH="$PATH:$(go env GOPATH)/bin"
```

The command that installs the `ant` CLI from source requires Go 1.26.11 or later, and its module path includes `v2`:

```bash
go install github.com/anthropics/anthropic-cli/v2/cmd/ant@latest
```

With the directory on your `PATH`, run `ant auth login` to sign in to the Claude API from your computer.